**Bringing saved Claude Science work into Claude**

A chemistry lecturer hears that the desktop program holding a semester of his saved work has shut down. Assuming that everything is gone, he starts rebuilding it from memory and old emails.

He can stop rebuilding. Saved work in the Claude Science desktop app isn't deleted when access to the standalone app ends. Access ended on December 16, 2026, or on January 8, 2027 for Enterprise, and Claude Science is now part of Claude.

The way to recover the work is to add it to Claude. The lecturer goes to https://claude.ai/move-claude-science and adds his saved work to Claude from there. If he has questions about the move, Anthropic also provides a migration FAQ for Claude Science.